Generic textbook graphs were no help to Kenji, a chemistry undergraduate with three weeks of his own titration readings and a report due Friday. He wanted to understand his numbers before writing a word.

Claude can draw a visual inside the chat that is built from what Kenji gives it. These inline visuals can use the conversation's context, uploaded files, or what Claude knows about the user. He uploads the readings and writes, "Here's my data. Help me see what's in it before I write anything up," and a chart appears to dig into together.

Other material works too. Lecture notes can become a map of how the ideas connect, and a difficult problem can lead to a quiz or a correction showing where he went off. The feature runs on claude.ai web and the desktop apps, on all plans while in beta, and not yet on mobile.